The CMEK feature, whose full name is customer-managed encryption keys, has Anthropic encrypt certain data at rest with a key that the customer creates in its own AWS KMS, Google Cloud KMS, or Azure Key Vault. Using it is optional on Claude products. The organization has to be eligible, and CMEK is turned on by contacting the organization's Anthropic account team. The person who then sets it up needs the role that the particular Claude product requires.